A bike-rental startup changes its damage-assessment rules every season. Each time, the developer uploads the new instructions as a brand-new package, receives a different identifier and updates his code to match. He now has several near-duplicates.

The Claude Platform Skills API has versions for this. A skill is a package of agent instructions, and an existing skill gains a new version through a `POST` to its versions path:

```
POST /v1/skills/{id}/versions
```

Here `{id}` is the existing skill's ID, so the revision lives under the same skill, for example `POST /v1/skills/skill_abc123/versions`. His old habit used `POST /v1/skills`, which creates a skill.

When a Claude Managed Agents agent definition references the skill, its `version` field accepts `"latest"` or a specific version number. The field is optional and defaults to `"latest"`.